**Which marketplace list Claude Code checks first**

When an organization maintains both a denylist and an allowlist of plugin marketplace sources, Claude Code consults the denylist first and `strictKnownMarketplaces` after it. The denylist works by matching where a marketplace is fetched from, so one that was registered earlier from a non-matching repository, URL, or path isn't blocked by it. In managed settings this list is called `blockedMarketplaces`.